# Troubleshooting: List Skill Versions Fails on Claude Platform on AWS

**Symptom.** A curl call to the beta List Skill Versions endpoint of the Claude API, made through Claude Platform on AWS, returns an error in place of the skill's versions.

**Read the error code first.** On an HTTP 400, look at `error.details.error_code` in the response body. This endpoint has two specific codes, both sent with status 400:

- `claude_code_key_creator_not_member`
- `organization_on_hold`

The endpoint, like every method, can also return the general HTTP errors, so a failure does not always carry one of these two codes.

**Compare the command with the AWS form.** It uses a regional host, SigV4 request signing with AWS credentials, a session token and a workspace header:

```bash
curl https://aws-external-anthropic.$AWS_REGION.api.aws/v1/skills/$SKILL_ID/versions \
    -H 'anthropic-version: 2026-10-21' \
    --aws-sigv4 "aws:amz:$AWS_REGION:aws-external-anthropic" \
    --user "$AWS_ACCESS_KEY_ID:$AWS_SECRET_ACCESS_KEY" \
    -H "x-amz-security-token: $AWS_SESSION_TOKEN" \
    -H "anthropic-workspace-id: $ANTHROPIC_AWS_WORKSPACE_ID"
```

`$AWS_REGION` appears twice, once in the host and once in the `--aws-sigv4` value.

**Check the header names.** The endpoint accepts the optional headers `anthropic-version` and `anthropic-workspace-id`, both strings, and `anthropic-beta`, which is an array of `AnthropicBeta` values.

**Check the skill ID.** `$SKILL_ID` fills `skill_id`, the single path parameter, a string that uniquely identifies the skill. If your own code rejects an ID before the request is sent, look for validation that assumes a fixed pattern. Skill IDs may change in format and length over time.